# Code review: labeling Compliance API sessions by product

This Python function, from a Claude Enterprise organization's export job, labels sessions by `product_surface`, the value that identifies the originating product in Compliance API session responses.

```python
def label(product_surface):
    if product_surface.startswith("office_agents"):
        return "Microsoft 365"
    if product_surface == "cowork":
        return "Cowork (all)"
    return "other"
```

**Comment 1: the prefix test mislabels Google sessions.** Claude for Microsoft 365, in the desktop or web apps, reports `office_agents/excel`, `office_agents/powerpoint`, `office_agents/word`, or `office_agents/outlook`. The Google add-ins share the prefix: `office_agents/google_docs`, `office_agents/google_sheets`, and `office_agents/google_slides`. Both sets arrive through the local session endpoints. A bare `office_agents` can come from either and names no app, so label it as unspecified.

**Comment 2: `cowork` is not all of Cowork.** It marks Cowork in Claude Desktop on the user's machine. Cowork sessions in the cloud come from the remote endpoints as `cowork_remote`, which includes sessions started on claude.ai web or mobile and cloud runs of Cowork scheduled tasks.

**Comment 3: "other" hides five products.** The local endpoints also return `claude_code` (terminal, Claude Desktop, or an IDE extension), `claude_science` (the Claude Science desktop app), and `claude_in_chrome` (the classic side panel and scheduled shortcuts), each running on the user's machine. The remote endpoints add `claude_tag` for Claude Tag sessions started in Slack and `claude_projects` for a project's conversation and its threads in the new projects experience.

**Comment 4: record maturity.** Coverage is stable for Cowork (local and remote), Claude Code, and Claude for Microsoft 365. Claude Science, the Google add-ins, Claude in Chrome, Claude Tag, and the new projects experience are in beta.